After a company-wide rollout, Oksana, an office manager at an engineering firm, collects complaints that look unrelated. One engineer's Claude setup screen says "Connect your mailbox", another's says "Your admin needs to approve access", and a third reads "Couldn't connect to Microsoft Graph". Someone who tried again got a Microsoft window saying "Need admin approval".

All four can come from one skipped step. Claude for Outlook reads mail and calendar data through Microsoft Graph, which needs a one-time admin consent for the whole tenant, separate from deploying the add-in. When that consent is skipped, people may see any of those three setup messages, and trying again from there may bring up Microsoft's own "Need admin approval" window.

Oksana should ask whether consent was granted. A Global Administrator or a Cloud Application Administrator can give it, and it takes effect immediately.